The source type `"scim"` marks an RBAC Group that was provisioned by an identity provider. The membership of such a group cannot be modified via the Claude API. As a result, the beta Add RBAC Group Member endpoint (`POST /v1/organizations/rbac_groups/{rbac_group_id}/members`), which Claude Enterprise organizations use to add a User to an RBAC Group, cannot add anyone to a group whose source type is `"scim"`.